A pension trustee is questioning the managers who invest her members' money. If one of them uses AI, she wants to know who is responsible for each use, what rules apply, and whether a person still answers for the results.

For T. Rowe Price, the September 10, 2026 announcement with Anthropic states three conditions that hold for each Claude application at the firm. First, the application is owned by the business. Second, it is governed by T. Rowe Price's standards for responsible use. Third, it is built so that human judgment and accountability stay at the center of client outcomes. These conditions cover the firm's research and multi-step work with Claude Cowork and its tool building with Claude Code, all of which run under the AI leadership model T. Rowe Price announced in August.